`Get-AppxPackage -AllUsers -Name Claude` may list more than one installed package on a Windows device that you want to move to the offline package of Claude Desktop on third-party (3P). In that case, have each user sign out of Windows, sign in, start Claude Desktop, and select **☰ > File > Exit**. Then list the packages again. If there is still more than one, or the result fits no documented case, remove nothing and contact your Anthropic representative.